**Questions from a Claude for Enterprise administrator about Claude Code**

*Where do I set limits on spending?*
Spend controls cover both spend limits and rate limits. Teams and Enterprise administrators set them in Organization settings at claude.ai/admin-settings/usage. Other providers differ: Claude Console uses organization and workspace limits, and third-party clouds rely on cloud budget controls or on a Claude apps gateway with per-user spend limits.

*Can I pull usage into my own reports?*
Yes. The Enterprise Analytics API returns per-user usage and cost data for Enterprise organizations. The similarly named Claude Code Analytics API serves Claude Console organizations.

*Does every Enterprise account get Zero Data Retention?*
Zero Data Retention (ZDR) is available to qualified accounts on Claude for Enterprise. Under it, Anthropic doesn't store prompts or model responses from Claude Code sessions after returning the response, except where it needs to in order to comply with law or combat misuse.

*Who is the HIPAA configuration for, and what does it change?*
It is meant for Claude for Enterprise organizations with HIPAA enabled. It turns some Claude Code features off and leaves others off by default.

*Can sessions use that configuration through a gateway?*
No. A gateway is a layer placed between developers and the provider, and sessions routed through one aren't eligible for the HIPAA configuration.